Sofia's MCP client fetches the full tool catalog at startup purely to learn which tools accept background execution, and her code for tracking that keeps breaking.

Her client follows the experimental tasks handshake in the Model Context Protocol `2025-11-25` specification, which SEP-2663 (created 2026-04-27) calls fragile. Support was declared at two levels: the method capability `tasks.requests.tools.call` said that `tools/call` MAY be task-augmented, and each tool's `execution.taskSupport` field said whether that tool accepted it. Clients opted in with a `task` parameter but MUST NOT include it where the method or tool lacked support. A client therefore had to call `tools/list` first and could not attach `task` to every request uniformly. The proposal describes this as confusing, implicit, and easy to get wrong. Its Tasks Extension uses one extension capability instead. The current MCP specification holds the authoritative rules.